`deletion_protection` is set on the Claude Tag channel resource itself, `anthropic_beta_claude_tag_slack_channel`, and not inside `settings`. Setting it to `false` and running `terraform apply` turns deletion protection off, the first step toward removing the Slack channel from Claude Tag.

```hcl
resource "anthropic_beta_claude_tag_slack_channel" "incidents" {
  deletion_protection = false

  slack = {
    workspace_id = "T01ABCD2EFG"
    channel_id   = "C0123456789"
  }

  settings = {
    enabled = false
  }
}
```

The example also turns Claude off, which the Claude Tag API usually requires before a removal. That API, called by Anthropic's Terraform provider, is in beta and serves Claude Enterprise organizations only.